**The Claude Desktop bootstrap response**

A bootstrap response is what an organization's bootstrap server, the HTTPS endpoint that hands Claude Desktop each user's configuration, sends back on success. It is `200 OK` with `Content-Type: application/json` and a JSON object. The object's keys are a subset of the published response schema and use the exact managed-configuration key names. For a device running a release before Claude Desktop 19.28495.0, a key that has an earlier name must be returned under that earlier name. Unrecognized keys are ignored, but an invalid value can turn a restriction on.